**The Bash sandbox in Claude Code 2.1.325**

Claude Code, Anthropic's agentic coding tool, can run Bash commands inside a sandbox. Version 2.1.325 changed four things about how that sandbox behaves.

The first concerns prompts. Sandboxed Bash commands now follow the normal permission flow by default, so running in the sandbox no longer spares a command from that flow. Anyone who wants sandboxed commands to keep running without prompts sets:

```
sandbox.autoAllowBashIfSandboxed: true
```

If managed settings are what turn the sandbox on, this value has to be placed in the highest-ranking managed source.

The second concerns protected files. The sandbox already refused sandboxed writes to `.claude` settings, skills, agents, commands and hooks in the launch folder, and 2.1.325 extended that refusal to added directories. The release also gave Claude a note for the case in which a sandboxed `git checkout`, `git stash` or autostash pull is unable to update protected files such as those in `.claude`.

Credentials are the third area. Programs that the sandbox starts for its own use, such as its network bridge, now run with neither Claude Code's sign-in tokens nor its API keys in their environment. Ripgrep, local git commands and the sandbox runtime's own helper programs also run without the passphrase of the mTLS (mutual TLS) client key.

The fourth change applies to hosted sessions. Claude Code on the web, cloud scheduled tasks and Cowork cloud sessions now start even when `sandbox.failIfUnavailable` is set. The reason given is that the hosted container has no command sandbox.